An Anthropic Terraform provider block with the default `platform` uses the first credential that is set, checking in this order:

1. `api_key`, `auth_token`, or `profile` in the block
2. `ANTHROPIC_API_KEY`
3. `ANTHROPIC_AUTH_TOKEN`
4. The `ant` CLI profile named by `ANTHROPIC_PROFILE`
5. The workload identity federation variables
6. The `ant` CLI's active profile

Settings written in the provider block therefore take priority over environment variables, and the active profile comes last.